A woman who runs a small furniture shop has been paying for search and social ads for a year. She suspects the setup is messy, has no budget for new software, and wants help inside Claude to check what is running, repair it and add new campaigns.

Google Ads and Meta Ads Skills by PaidSync.ai is a plugin in the Claude marketplace aimed at that job. Its listing, at claude.com/marketplace/plugins/paidsync-ads-skills, describes it as free ads skills that audit, fix and build across five products: Google Ads, Meta Ads, LinkedIn, GA4 and Tag Manager. The three verbs match her three needs, and the skills being free matches her budget. To get it, she opens the listing and chooses "Add to Claude". According to the listing, the skills then work from her exports or live through the bundled PaidSync connector.